# Design note: handling responses from a service account role update

An internal tool changes service account roles through Update Service Account Workspace Member in the Claude API's beta organization API, using `POST /v1/organizations/workspaces/{workspace_id}/service_accounts/{service_account_id}` with an `org:admin` OAuth access token. This note sets out how the tool treats each outcome.

**HTTP 200.** The body is a `BetaServiceAccountWorkspaceMember` object. The example response has six fields: `type`, set to `"service_account_workspace_member"`; the identifiers `workspace_id`, `service_account_id` and `created_by_actor_id`; the boolean `implicit`; and `workspace_role`. The tool stores the returned `workspace_role` over its previous record, since a role sent to this endpoint replaces the current one.

**HTTP 400.** Updating a membership in an archived workspace returns this status. On a 400, the tool's message prompts the operator to check whether the workspace has been archived.

**HTTP 403.** The tool reads `error.details.error_code` from the response body. The value `sandbox_egress_restricted` is the error code listed for this endpoint, and the tool displays it verbatim to the operator.

**Any other status.** Every Claude API method can return the general HTTP errors, so the tool keeps a fallback branch that shows the status and the body.

**Cases kept away from this endpoint.** Archived service accounts are filtered out, because the endpoint rejects them. A service account whose default-workspace membership is implicit is sent to `POST /workspaces/{workspace_id}/service_accounts` to be added explicitly, because only explicit memberships can be updated.